The language setting in the Claude web and desktop apps governs the interface, and it places no restriction on conversations. After changing it, a user can still chat with Claude in any language. Claude converses in whichever language the user uses, so an interface set to Korean does not force the chat into Korean.